**An inventory database behind the firewall, and an agent in Anthropic's cloud sandbox**

A company keeps its inventory database on an internal network, with a private MCP server in front of it. Its Claude Managed Agents (beta) sessions run in Anthropic's cloud sandboxes, and the team is happy to leave code execution there. Switching to a self-hosted sandbox would change where the code runs, which is a separate matter from how Anthropic gets to that server. The feature that governs Anthropic's path to MCP servers in your network is the MCP tunnel.